Events that happen before a Claude Managed Agents stream opens are not delivered on it. A Go program that sends its message first can therefore miss the start of the turn. The fix is a fixed sequence in the Anthropic Go SDK's beta API: open, schedule the close, send, read, check. That maps to `client.Beta.Sessions.Events.StreamEvents`, `defer stream.Close()`, `client.Beta.Sessions.Events.Send`, the `stream.Next()` loop and `stream.Err()`.

```go
stream := client.Beta.Sessions.Events.StreamEvents(ctx, session.ID, anthropic.BetaSessionEventStreamParams{})
defer stream.Close()
// only now: Events.Send with the user message,
// then loop on stream.Next(), then check stream.Err()
```